**A long-running thread missed the update**

Jonas, a support analyst, has been working with Claude in one Slack thread since morning. At noon the admin connected the company's order-lookup service. Colleagues who start fresh threads can use it, but Claude in his thread hasn't.

With Claude Tag, new threads pick up a newly connected gateway (the company-run service in front of internal systems) on their own. In a thread that's already running, Jonas asks Claude to use the gateway and includes its address, for example `https://gateway.example.com`.

If Claude still can't see it, he sends this in the same thread:

```text
@Claude !restart
```

Claude then continues from a fresh session with the organization's current configuration.